A tutoring company's founder has just approved her 30-day promotion plan and asks, "What now?" Earlier in the session she turned down a review of last month's marketing.

The content-strategy skill in Anthropic's Small Business plugin names the follow-ups to an approved brief. The natural next step is "make the content", where `social-content-engine` turns the brief into the standing calendar and the posts. Also nearby are "run this brief", where `canva-creator` does a one-shot campaign build from that exact brief, and "is my marketing working", where `growth-pulse` checks whether last month's push paid off.

Claude is told to offer at most three next steps and to skip any offer the owner already declined in the session. Because the founder declined the marketing check, `growth-pulse` is left out of what she is offered.